**How to record a workflow demonstration for Claude computer or browser use**

Anthropic's article "Best practices for computer and browser use with Claude" (May 13, 2026) describes a way to teach Claude a task by showing it: a person performs the task, the system records it, and the recording is later given to Claude as context. Anthropic uses the pattern in Claude in Chrome under the name "Teach Mode". The guidance covers the Claude 4.6 family (Opus 4.6, Sonnet 4.6, Haiku 4.5) and Opus 4.7.

1. **Capture the minimum set.** Record click events, keyboard input and navigation changes, and take a screenshot at each action.
2. **Describe every click in words.** The human-readable description can come from aria-labels, from text content, or from a quick Claude call.
3. **Store the target twice.** Selectors hold up better when a layout changes, and coordinates give Claude a visual fallback when selectors break. Save the viewport dimensions too, so that coordinates can be scaled if playback happens in a different environment.
4. **Mark the click on the screenshot.** A colored circle at the click position lets users verify that the right element was recorded, and at playback it shows Claude exactly where the action occurred.

The sample handler performs steps 2 to 4 for a click. `WorkflowStep` is the dataclass that holds one recorded action.

```python
def on_click(event):
    step = WorkflowStep(
        action="click",
        selector=generate_selector(event.target),
        coordinates={"x": event.client_x, "y": event.client_y},
        url=current_url(),
        description=generate_description(event.target),
        timestamp=now(),
        viewport_dimensions=get_viewport_size(),
    )
    # Annotate screenshot with a circle at the click position
    screenshot = capture_screenshot()
    step.screenshot = annotate_with_circle(screenshot, event.client_x, event.client_y)
    workflow_steps.append(step)
```

The circles exist only in the recording, so the playback prompt should clarify that they are recording artifacts and not part of the live UI.